**Self-test: four questions on dropped `thinking` blocks**

These questions concern preserved thinking on the Claude API and `/claude-api preserved-thinking-migration`, a subcommand of the `claude-api` skill in Claude Code.

**1. An agent loop removes a tool from `tools` at turn six. Do the `thinking` blocks from earlier turns stay valid?**
No. Preserved thinking holds a block valid only while the `system` prompt, `tools` and preceding messages remain the same. Changing `tools` is an edit to that history, and so is rewriting the `system` prompt or an earlier message.

**2. Which step shows the turn at which a conversation loses its blocks?**
Measure does. It replays the multi-turn sessions captured from your application with `"drop_block"`, then names the conversations that lose `thinking` blocks, the turn and the cause. Replays are real, billed Messages API requests, sent after you approve the stated cost.

**3. The skill has found three separate edits. When does it measure again?**
It measures after each fix. In the Fix step, every edit is swapped for the matching pattern in the guide "Change tools or instructions without failing the prefix check", and a new measurement follows each swap. The final Report step summarizes the causes, the change made for each, and the before and after counts.

**4. Can the run show whether dropped blocks affect quality?**
It can if the project has an eval. In that case the skill compares scores and token usage with and without dropped `thinking` blocks. The comparison depends on an eval being present in your project.